# Model profile: Claude Haiku 4.5 compared with Claude Haiku 5.5

Claude Haiku 4.5 is an older model, and Claude Haiku 5.5 is the Haiku entry in the latest lineup alongside Claude Fable 5.2, Claude Opus 5.6 and Claude Sonnet 5.6. Where possible, default to the latest models, even though older ones might still be available.

| | Claude Haiku 4.5 | Claude Haiku 5.5 |
| :-- | :-- | :-- |
| Context window | 200K tokens | 1M tokens |
| Max output | 64K tokens | 128K tokens |
| Base input price | $1 / MTok | From $0.10 / MTok |
| Base output price | $5 / MTok | From $0.50 / MTok |

MTok stands for one million tokens.

**Limits.** Claude Opus 4.5 shares the 200K / 64K limits of Claude Haiku 4.5, at $5 input and $25 output per MTok. Moving from one to the other therefore adds no room for longer inputs or outputs. All four latest models have the 1M window and 128K output.

**Code execution.** The Models API, which reports each model's capabilities, has two similarly named flags, and they differ for Claude Haiku 4.5:

```text
server_tools.code_execution.supported   true
code_execution.supported                false
```

The first flag says that the model accepts at least one version of the code execution tool. The second, the top-level `code_execution` capability, says whether code that Claude runs in that tool can call the other tools in the request, as in programmatic tool calling. Claude Haiku 4.5 can thus be given the code execution tool, but its code cannot call the request's other tools. An application that depends on programmatic tool calling should check `code_execution.supported` for each candidate model.